A notification dot on the **Settings** menu of the Claude for Government tenant admin portal means that some required step has not been finished. Tenant administrators who see it should return to the page they normally completed once during initial setup, which lists what blocks their organizations from using Claude. That page is Readiness, opened by going to **Settings > Readiness**.